Adding a second bucket to an AWS account that already has one connected means creating a second CloudFormation stack, or a second Terraform folder if you use Terraform. The first bucket's stack or folder cannot also serve the new bucket. With that separation in place, both buckets can be connected as customer-owned storage for Claude under Anthropic's Enterprise Frontier Safeguards (EFS), which is in beta.